"List every new dependency and say what it is for," the tech lead of a bus-charter booking service tells a junior developer. The change under review prints a record of each Claude call to the console while the Go service drafts trip itineraries.

Console tracing of the Anthropic Go SDK uses four OpenTelemetry packages:

```go
import (
    "go.opentelemetry.io/otel"
    "go.opentelemetry.io/otel/exporters/stdout/stdouttrace"
    "go.opentelemetry.io/otel/propagation"
    sdktrace "go.opentelemetry.io/otel/sdk/trace"
)
```

The root `otel` package handles registration through `otel.SetTracerProvider` and `otel.SetTextMapPropagator`. The console exporter, which prints spans (timed records of operations), comes from `stdouttrace`, by way of `stdouttrace.New`. From `propagation` comes `propagation.TraceContext{}`, the propagator that lets the SDK send the `traceparent` header. The last package provides the tracer provider through `sdktrace.NewTracerProvider`, and it is imported under the alias `sdktrace`.